A wine shop's pairing assistant sends Claude the tasting notes that best match a customer's question. During a tidy-up, a developer deleted an argument that looked redundant, and both embedding calls now pass only the text and the model.

That argument was `input_type`, and it should go back. The shop uses Voyage AI, a third-party provider of embeddings (numerical vectors that capture meaning), because Anthropic has no embedding model of its own. Every retrieval task, RAG included, should set `input_type`: `"document"` for the stored notes, `"query"` for the customer's text. Leaving it out or passing `None` is the thing to avoid. The value makes Voyage AI prepend a special prompt before embedding, which can yield better dense vectors and better retrieval quality.

```python
import voyageai

vo = voyageai.Client()
notes = ["Dry white with citrus, good with grilled fish."]

note_embds = vo.embed(notes, model="voyage-4", input_type="document").embeddings
query_embd = vo.embed(
    ["What goes with sea bass?"], model="voyage-4", input_type="query"
).embeddings[0]
```